# Reading applying-brand-guidelines as a Pattern for a Brand Skill

Anyone drafting a branding skill for Claude can study applying-brand-guidelines in the anthropics/claude-cookbooks repository. Four features of its SKILL.md file, which describes the made-up Acme Corporation, can be examined in turn.

**A short metadata block comes first.** Between two `---` lines, YAML frontmatter sets `name: applying-brand-guidelines` and a `description` stating that the skill "applies consistent corporate branding and styling to all generated documents including colors, fonts, layouts, and messaging". Those are the only two fields, and Markdown instructions make up the rest.

**Rules are grouped by topic.** The headings run from brand identity through visual standards (palette, typography, logo usage), per-format document standards and content guidelines (tone, standard phrases, data presentation), and on to quality standards, application instructions, scripts and notes.

**Brand values are exact.** Each color has a hex code, usually an RGB value, and an assigned use:

```markdown
- **Acme Blue**: #0066CC (RGB: 0, 102, 204) - Headers, primary buttons
- **Warning Amber**: #FFC107 (RGB: 255, 193, 7) - Cautions
```

The font family is given with fallbacks as Segoe UI, system-ui, -apple-system, sans-serif. Each level of the hierarchy (H1, H2, H3, body, caption) states size, weight and color; H1, for instance, is 32pt, Bold, Acme Blue. The logo goes in the top-left corner of the first page or slide, 120px wide, with at least 20px of padding on all sides.

**A procedure says how to use the values.** For any document, Claude is told to begin with brand colors and fonts, apply the appropriate template structure, put the logo on the first page or slide, keep formatting consistent, review the result against brand standards, and ensure that it looks professional.